Ravi, a freelance web developer, left a Claude Code session migrating tests in the background. When he tried to reopen it from another terminal to add an instruction, Claude Code refused because the session was still running, so he got used to waiting until it finished.

Claude Code 2.1.285 (September 29, 2026) removed that obstacle. It improved `/resume` and `claude --resume` so that they open a session running in the background instead of refusing. The release also let a prompt travel with the command:

```
claude --resume <id> "prompt"
```

Ravi replaces `<id>` with the session's ID and `"prompt"` with his instruction, and the text is sent to the background session as its next turn. If he only wants to look in, `/resume` opens the session.